An Admin API key scoped to `read:claude_tag` or `write:claude_tag`, created in claude.ai by the primary owner of a Claude Enterprise organization, is the credential for the `/v1/organizations/claude_tag/` endpoints. Those endpoints form the Claude Tag API, which is in beta and handles Claude Tag settings in Slack. A team whose organization is a Claude Platform (Claude Console) organization cannot use it.